Brief-section-drafter, a skill in the litigation-legal plugin of Anthropic's claude-for-legal repository, lists producing a final brief among the things it does not do. What it delivers is a draft. The skill states the follow-up work plainly: "Every cite needs verification, every argument needs a partner's eyes." The output of a drafting run is therefore a first version that still needs its citations checked and its arguments reviewed by a partner.